**`extraHeaders`: not for `anthropic-workspace-id` in PHP**

`extraHeaders` on the client is the wrong place for the `anthropic-workspace-id` header in the Claude API PHP SDK. The tool runner and the Managed Agents methods send `extraHeaders` of their own, and theirs replace the client's, so the workspace value would be dropped on those requests. For a key that isn't scoped to one workspace, a middleware sets the header client-wide and does reach those methods, while `workspaceID:` handles individual `create()` calls.